Jonas, a developer at a small publishing company, has had access to Claude Code for a week without using it. He can't decide where to begin: a toy project feels pointless, and rewriting the whole content system feels reckless.

A good first task for Claude Code is real but contained. The ideal candidate is a bug or chore that has been postponed because it is tedious rather than difficult. This is the answer that the Claude Code champion kit, a guide for people who help their team adopt the tool, suggests when someone asks, "What should I try it on first?"

Jonas looks through his backlog with that test in mind. He skips the rewrite and picks a small date-formatting bug that he has put off for weeks only because tracking it down seemed dull.